**Reaching UniProt, Ensembl, Europe PMC or bioRxiv from Claude**

To have Claude work with UniProt, QuickGO, Ontology Lookup Service, MyGene.info, InterPro, Human Protein Atlas, Europe PMC, Ensembl or Ensembl BioMart, Antibody Registry, or Alliance of Genome Resources, the Claude Science plugin to use is Gene and protein lookup. For bioRxiv together with PubMed, the matching plugin is Biomedical literature. Note that Europe PMC is listed under Gene and protein lookup, not under Biomedical literature.